**New here. What's the minimum I need to change to make my OpenAI SDK code call Claude?**

Three settings, provided you are on an official OpenAI SDK. Anthropic's OpenAI SDK compatibility layer accepts your requests once you make these edits:

1. **Base URL:** set it to the Claude API at `https://api.anthropic.com/v1/`.
2. **Key:** swap your OpenAI key for a Developer API key from the Claude Console.
3. **Model:** name a Claude model, such as `claude-opus-5-6`.

One kind of key needs an extra step. A personal or service account key scoped to the organization also requires the `anthropic-workspace-id` header on each request. After that, check which request fields the layer supports, because some are ignored and some return a 400 error.